**Q: I'm new to administering Claude Code. I turned on WSL sessions for Claude Code Desktop and tried to extend our company policy to them. How can I tell whether it actually took effect?**

Check from inside the Linux side. Open the WSL distribution, start the Claude Code CLI there, and run:

```
/status
```

Read the `Setting sources` line in the output to verify that your managed settings, meaning your organization's policy, apply.

Running the check within the distribution matters because the Claude Code process for a WSL session runs there and finds managed settings through the WSL discovery path. Windows-only policy reaches it only when `wslInheritsWindowsSettings: true` has been deployed through the HKLM registry or the `C:\Program Files\ClaudeCode` file.